**How do I control what the secrets are called when self-hosted Claude Managed Agents writes them to my secret manager? I want them all easy to spot.**

Set `secret_store.prefix` (environment variable `CMA_SECRET_STORE__PREFIX`). Every secret that the server creates has a name starting with this value, and the setting is required whenever `secret_store.type` is set. The final character depends on the manager:

| `secret_store.type` | Prefix must end with | Example |
| --- | --- | --- |
| `aws_secrets_manager` | `/` | `agents/` |
| `hashicorp_vault` | `/` | `agents/` |
| `gcp_secret_manager` | `-` or `_` | `agents_` |
| `azure_key_vault` | `-` | `agents-` |

An underscore ending works only for Google Cloud, while a hyphen ending works for both Google Cloud and Azure.